Omar likes to keep an eye on what is running behind his Claude Code session. The list used to mix his own jobs with housekeeping entries he never started. After updating, those entries seem to have disappeared, and he wants to know whether they still run and where to see them.

They were grouped rather than removed from view. Claude Code 2.1.285, released September 29, 2026, changed the `/tasks` command to fold the background work that Claude Code runs for itself under a single row labeled "System tasks". Pressing Enter on that row shows the tasks inside it.

Omar runs `/tasks`, moves to the "System tasks" row, and presses Enter whenever he wants to inspect Claude Code's own background work. When he only cares about his own jobs, he can leave that row folded.